An editor at a trade publisher has many test prompts for a house-style Agent Skill. Running them one after another takes a long time, and he suspects that earlier tests are coloring later ones. Anthropic identifies both problems: running evals sequentially can be slow, and accumulating context can bleed between test runs. Evals are tests that check Claude does what the author expects for a given prompt. Skill-creator's multi-agent support, announced on March 3, 2026, spins up independent agents that run the evals in parallel. Each agent works in a clean context and has its own token and timing metrics. Anthropic describes the result as faster results with no cross-contamination between the tests.